The HTML-only MVP of MCP Apps limits the extension's first version to one content type, `text/html;profile=mcp-app`. SEP-1865, created on 2025-11-21 for the Model Context Protocol (MCP), listed five reasons. HTML is universally supported and well understood. It has the simplest security model, the standard iframe sandbox. It allows screenshots and previews to be generated, for example via html2canvas. It is sufficient for most observed use cases. Finally, it provides a clear baseline for future extensions. The proposal is Final, so changes made after finalization are not part of it.